Noor, a technical writer, has a Claude Code mod that reads a notes file and a saved counter. Her test's fake file reader compares the path with `'notes.md'` for equality, never matches, and hands back empty text.

In a test run with `claude plugin test`, these fakes are stubs, functions registered with `on` that answer the mod's calls in Claude Code's place. For `$.fs.read`, `e.path` arrives as an absolute path, so the stub should compare with `endsWith`. For `$.store.get`, the stub looks up `e.key`. Both return an object whose `value` field holds what the call resolves to in the mod:

```typescript
const saved = new Map([['count', 7]])
on('store.get', ($, e) => ({ value: saved.get(e.key) }))
on('fs.read', ($, e) => ({ value: e.path.endsWith('notes.md') ? '# Notes' : '' }))
```

With these in place, reading the notes file yields `# Notes`, any other path yields an empty string, and the `count` key yields `7`.